A logistics company's platform team knows that its nightly shipment-report job spends too much but cannot decide what to fix first. In Claude Code, `/claude-api cost-optimize` audits application code that uses the Claude API. After profiling spend, it ranks the available savings. Anthropic's article "Reducing cost and improving performance with Claude Platform" lists them starting with prompt caching, which reuses the processed state of a repeated prompt prefix. The list continues with trimming what each request carries, including a prompt-audit that removes anti-patterns from instructions, then bounding output and batching unattended work. If the team supplies an evaluation, the command goes further and computes cost and performance across effort levels (how hard Claude works) and model choices, showing how savings trade off with performance.